**Is my prompt sent only on the first scheduled run of a Claude agent, or on all of them? And must it be a chat-style message?**

It applies to all of them. In a Claude Managed Agents scheduled deployment (beta), each run starts a session, and the initial event is what begins the work in every one of those sessions. A text prompt goes inside `initial_events` as a `user.message`, shown here as the Python SDK argument:

```python
initial_events=[
    {
        "type": "user.message",
        "content": [{"type": "text", "text": "Run the weekly compliance scan."}],
    },
]
```

A message is not the only choice, because a `user.define_outcome` event can act as the initial event instead. The deployment needs at least one event of either type.